The setup screen of a workflow-automation tool shows Amara a single empty box with a label asking for her Claude key. She runs bookings for a dog-grooming chain and wants the tool to have Claude draft appointment follow-ups.

A Developer API key fits here. It is the Claude API credential to choose in a tool that asks for a key, and also on a server with no identity provider, meaning no service that gives the workload a signed token saying what it is. The key is a secret that you create and send with each request, and it reaches one workspace or several.

In the Claude Console, Amara looks for the **API keys** page, since the Console calls a Developer API key simply an "API key". She avoids the other kind, the Admin API key, which manages organizations and can't call Claude.